On the pilot laptops at Fatima's company, users sign in to Claude Enterprise but their earlier Claude Desktop work never arrives. She finds `requireCoworkFullVmSandbox` set to `true` in the profile that carries the Claude settings, a line that had no effect while the app ran on the cloud provider.

That line explains the stall. Claude Desktop on a cloud provider ignores the key, but Claude Enterprise applies it, so tasks run only in the VM sandbox and the migration waits until the key is gone. Fatima should remove it as part of the configuration change and keep it out afterward. Setting it again would leave users unable to continue their migrated tasks. If her organization does need tasks confined to the VM sandbox in Claude Enterprise, she should raise that with its Anthropic account team before migrating.